Claude Tag is one of the features disabled when Zero Data Retention (ZDR) is enabled for a Claude Code organization on Claude for Enterprise. The reason is what Claude Tag keeps: it retains channel memory and session transcripts. Under ZDR, features that require storing prompts or completions are switched off automatically at the backend level, and Claude Tag falls in that group.